Dario runs support tooling for a furniture retailer and has given Claude a time-lookup function through the Claude API. Reading a response, he sees two different pieces and wonders which one is meant for the customer and which one is meant for his program.

During tool use, the assistant message from Claude typically holds two kinds of blocks. The text block is human-readable and explains what Claude is doing, for example: "I can help you find out the current time. Let me find that information for you". The ToolUse block is addressed to the developer's code, and it says which tool to call and what parameters to use.

So the text block is the part written for a person, and the ToolUse block is the instruction that Dario's code acts on by calling his function.